False information in Claude's answers can drop drastically when the prompt makes clear that uncertainty may be acknowledged. The permission should be given explicitly, written out as part of the instructions. This basic anti-hallucination strategy, where a hallucination is incorrect or context-inconsistent text, is known as allowing Claude to say "I don't know." Some errors can still get through, and high-stakes information calls for a separate check.